`prompt_cache.hit_ratio`, in the JSON that Claude Code v2.1.251 or later sends to a status line script, is cache read tokens as a fraction of all input tokens this session. Its value lies between 0 and 1. The denominator adds up cache reads, cache writes, and uncached input. As long as those counts are all zero, the field is `null`.